# An administrator's order of work for remote coding

A game studio's programmers ask Helen, the IT administrator, to let Claude run on their cloud workstations instead of their laptops. The studio uses Claude Desktop on third-party (3P), version 1.40609.0 or later, so SSH remote sessions fit: the Claude Code engine runs on the workstation, and the interface stays on the laptop.

Helen works through three steps:

1. She confirms that the studio's inference credential kind works on a remote host and reviews who on the host can get the credential.
2. She prepares hosts and devices. Each host needs its own network route to the inference endpoint, devices need the OpenSSH client, and Windows devices have further requirements.
3. She sets `sshHostAllowlist` in the managed configuration and lists only hosts that she trusts.

In the in-app configuration window, the key appears in the **Code surface** section while Code is enabled.